**Q: New to this. How do people unit test Rust code that calls the Claude API? Do I have to write all the fakes myself?**

The Anthropic Rust crate (`anthropic`, public beta) ships helpers for this in its `test-util` Cargo feature, which exists for testing code that calls the API. It is off by default, so enable it first:

```sh
cargo add anthropic --features test-util
```

The feature adds three items. One is the `transport::mock` module, which sits inside the `transport` module used for HTTP clients. Another is `Message::mock`, on the `Message` type. The third is `beta().webhooks().sign`, on the beta webhooks resource. None of the three is available unless `test-util` is enabled.